**The `--allow-account-switch` flag and its related message**

`--allow-account-switch` is the Claude Code flag that covers the message beginning `This session was started with <sign-in>, and this run would send its history using`. The placeholder `<sign-in>` stands for the sign-in that the session was started with, and the words after the comma turn to what the current run would use to send the session's history. When that message appears, `--allow-account-switch` is the flag to look up.